**Invoking /privacy-legal:dpa-review**

`/privacy-legal:dpa-review` is the command that runs the Data Processing Agreement (DPA) review skill of the privacy-legal plugin in Anthropic's claude-for-legal repository. Its argument hint is `[file | Drive link | paste text]`, so the agreement can be supplied in any of those three forms. A call with a file looks like this:

```
/privacy-legal:dpa-review customer-dpa.pdf
```

The skill's description also lists phrases that should trigger it: "review this DPA", "check this data processing addendum", "customer sent their DPA" and "is this DPA okay". Attaching a DPA is listed as a trigger too.